Denying `unreadable` has a wide reach and clear gaps. The value appears in a file frame's `sensitivity_labels.type`, in the beta file checks of Claude Enterprise Inference hooks, when a file can hold a Microsoft Purview label but Anthropic couldn't read one. An AI security server that denies it blocks old Office files with no label and damaged files. It also blocks encrypted newer Office files and PDF files that need a password or key, if they have no readable label. Some encrypted files escape: a PDF that opens with no password normally gives `found`, and an encrypted ZIP file normally gives `not_applicable`.